**Choosing how long plain-text output should last in Claude Code**

How long a user wants plain, labeled output from the Claude Code CLI decides which switch to use. A single session calls for the `--ax-screen-reader` flag. Covering each session in a terminal calls for the environment variable `CLAUDE_AX_SCREEN_READER=1`. A permanent change calls for `"axScreenReader": true` in the settings file `~/.claude/settings.json`. Each of these three turns on the same feature, screen reader mode, whose minimum Claude Code version is 2.1.181.